**The Anthropic Java SDK supports Java 8, so the MCP helper artifact is automatically fine on our Java 8 servers too, correct?**

Don't assume that. "Java 8 or later" is the requirement stated for the core Anthropic Java SDK, the `anthropic-java` artifact. The client-side MCP helpers ship separately as the `anthropic-java-mcp` add-on, and that add-on has its own Java version requirement, which Anthropic documents together with the client-side MCP helpers. Look it up there and compare it with your servers' JDK before adding this line:

```kotlin
implementation("com.anthropic:anthropic-java-mcp:3.27.0")
```

Keep two kinds of version apart. The artifact version of the add-on has to match `anthropic-java` (3.27.0 for both in this example), but a matching artifact version doesn't tell you which Java version the add-on needs.